**If I shut my laptop while Claude is halfway through a long research job, does it die?**

That depends on what the task touches. In the new Claude experience, where chat and Claude Cowork are one, more involved tasks keep running in the cloud after you close the laptop or leave the page. When you return after it finishes, the result is in the conversation. You could ask Claude to research project management tools for small teams and write a comparison, then check back later. The exception is any task that uses files or apps on your computer. Those need Claude Desktop to be open.